**Q: I'm new to the Claude API reference and found "External Keys" under the beta organization endpoints. What can I do with them?**

The External Keys endpoints manage external key configs for the caller's organization, and they all sit under `/v1/organizations/external_keys`. The Claude API offers six operations: create, list, get, update, delete and validate.

```
POST   /v1/organizations/external_keys
GET    /v1/organizations/external_keys
GET    /v1/organizations/external_keys/{external_key_id}
POST   /v1/organizations/external_keys/{external_key_id}
DELETE /v1/organizations/external_keys/{external_key_id}
POST   /v1/organizations/external_keys/{external_key_id}/validate
```

Create and list work on the collection path. Get, update, delete and validate act on a single config, identified by `external_key_id` in the path. Validation checks the config against the customer's KMS (key management service).